**Keeping generated test tasks for later evaluation**

Once Claude has produced a list of test tasks for a prompt evaluation, writing them to disk makes them simple to load when the evaluation runs. In Python, `json.dump` handles this for a list held in `dataset`:

```python
with open('dataset.json', 'w') as f:
    json.dump(dataset, f, indent=2)
```

Claude Academy's "Building with the Claude API" course uses exactly this step, and the result lands beside the notebook as a file named `dataset.json`.